# Which setting answers which Claude Code question?

An administrator who wants to know where and how members can run Claude Code can read the enforced state from the Compliance API with `GET /v1/compliance/organizations/{organization_id}/settings`. Pick the boolean by the question. Labels in quotes are the admin setting names, which can change.

| Question | Setting | Admin label |
|---|---|---|
| Can members use Claude Code in the Claude desktop app? | `claude_code_desktop_enabled` | "Desktop" |
| Can they use it in cloud sessions? | `claude_code_web_enabled` | "Cloud sessions" |
| Can they use fast mode? | `claude_code_fast_mode_enabled` | "Fast mode" |
| Can they run dynamic workflows? | `claude_code_workflows_enabled` | "Dynamic workflows" |
| Is Claude Security on? | `claude_code_security_enabled` | "Turn on for your organization" |

**If the question is about unattended cloud runs,** read `claude_code_routines_enabled`, labeled "Scheduled tasks". It reports whether members can create tasks that run Claude Code in the cloud on a schedule or from a webhook trigger. Before turning it off, account for its reach: Cowork's scheduled tasks in the cloud are turned off with it, while Claude Tag's scheduled tasks can still run.

**If the question is about members' own environments,** read `claude_code_personal_environments_disabled` and reverse your usual interpretation. True means that members are blocked from creating personal Anthropic-hosted environments for Claude Code, and also from starting cloud sessions or scheduled tasks in such environments. The admin setting is phrased positively, as "Allow members to create personal environments", so the API value is true when that setting is off.